# Decision guide: which Anthropic Python SDK version does an admin tool need?

Find each task that the tool performs and require at least the highest version among them.

| Task | Added in |
|---|---|
| Read `group`, with its `display_name`, on rate limits | 1.7.0 (2026-09-18) |
| Use `include_inherited` and `source` with workspace rate limits | 1.9.0 (2026-09-28) |
| Call Organization API endpoints as generally available (GA) | 1.10.0 (2026-09-30) |
| Use Admin API Claude Enterprise analytics, spend limits, and role-based access control (RBAC) groups and roles | 1.10.0 |
| Pull per-user usage and cost reports | 1.10.0 |
| Work with Plugins and Plugin Marketplaces, or remove a plugin's org-wide installation setting | 1.10.0 |
| List spend limits | 1.11.0 (2026-09-30) |
| Read `display_name` on RBAC roles, or pass `include_default` when listing workspaces | 1.12.0 (2026-10-07) |
| Use types for the Chat and Cowork unified analytics metrics | 1.13.0 (2026-10-09) |
| Work with Admin API telemetry destinations and their test endpoint | 1.14.0 (2026-10-14) |

**Watch the two releases dated 2026-09-30.** Spend limits entered the Admin API in 1.10.0, but the endpoint that lists them was added in 1.11.0. The `organization_type_not_supported` error for spend limit lists followed in 1.14.0.

**Avoid deprecated fields in new code.** Version 1.7.0 deprecated `group_type` on rate limits when it added `group`, and version 1.12.0 deprecated `name` on RBAC roles when it added `display_name`.

**Check related needs.** A tool that also inspects models benefits from 1.12.0, which added lifecycle stage fields and a filter to `/v1/models` and `line` on model objects. One that handles Managed Agents needs 1.13.0 for workflows, multiagent configuration and thread status filtering, and 1.14.0 for `execution_identity` on agents.